# How to authorize subscriptions on an MCP Events server

These steps are for server authors implementing SEP-3415, the Model Context Protocol Events extension proposal created 2026-10-05. A client subscribes by giving an event type's name and arguments, and events reach it by poll, push or webhook. The running example is a Slack server.

**1. Decide whether callers are authenticated.** This choice limits your delivery modes. A server without authentication may offer poll and push, but webhook delivery is not available to it. Such a server sets its own subscription policy, and accepting every subscription is allowed.

**2. Check permission when the subscription is made.** For an authenticated caller, the server MUST confirm that the principal (the identity behind the request) may subscribe to this event type with these particular arguments. The arguments matter as much as the name: the Slack server looks at which channel was specified and verifies that the user has access to it.

**3. Check again while delivering.** Permissions change after subscribe time, so the server SHOULD re-verify them periodically. When access has been revoked, as when the user is removed from the Slack channel, terminate the subscription using the termination signal that belongs to its delivery mode.

**4. Look at existing server-side work if you use Python.** SEP-3415 lists `mcp-webhook-events` as a server implementation built on the official MCP Python SDK. It adds `events/list`, `events/subscribe` and signed webhook delivery, and it does so without forking the SDK. Because it delivers by webhook, step 1 applies: webhook subscriptions need an authenticated principal.